A request can succeed and still return boxes that don't line up with the picture you sent. The usual explanation is that the picture was bigger than the model's limits, so the Claude API scaled it down, and Claude's coordinates describe the scaled copy. This automatic resizing is the default for oversized images. It stops at the API's request limits, where a validation error ends the request. It also doesn't apply to images that opt into the oversized-image error or to computer use and browser use `tool_result` images.